A freelance developer named Tomasz has installed the partner-built Zoom plugin for Claude, from Anthropic's knowledge-work-plugins repository. He wants guidance on putting Zoom's customer support tools in a browser, and he looks for a slash command for it among `/start`, `/setup-zoom-oauth`, `/build-zoom-meeting-app`, `/build-zoom-bot` and `/debug-zoom`.

The skill he is after, `contact-center/web`, is not one that a user calls directly. Its front matter marks it `user-invocable: false` and instead lists trigger phrases:

```yaml
user-invocable: false
triggers:
  - "contact center web"
  - "zcc web sdk"
  - "getengagementcontext web"
  - "onengagementcontextchange"
  - "contact center smart embed"
  - "zcc-init-config-request"
```

These six phrases are the ones the skill lists as its triggers. They range from a general description ("contact center web") to specific identifiers such as "onengagementcontextchange" and "zcc-init-config-request", so Tomasz can see which topics the Zoom Contact Center SDK for Web skill is tied to.